**Q: Am I right that Optiver tests a new model before letting engineers move their work to it? And how do they access Claude in the first place?**

You are right. At the trading firm Optiver, every new model runs against a fixed evaluation suite before work moves to it. As for access, Optiver's engineers reach Claude through the firm's model gateway, which sits inside infrastructure that Optiver already governs. Both practices are described in Anthropic's customer case study on Optiver's use of Claude Code for engineering work such as exchange connectivity.